**Briefing: the Reco plugin listing**

Reco is a plugin that appears in the Claude plugin marketplace on claude.com. Its listing carries the label "Anthropic verified".

The listing is located at https://claude.com/marketplace/plugins/reco. Alongside the plugin's name and its verification label, the page has an entry titled "Plugin source" with a link that reads "View source".